Oleg writes the onboarding guide for his team at an online bookshop. A new hire says the wording on her screen doesn't match the guide's section on scheduling work in the cloud, and asks whether the feature was removed.

The mismatch comes from a wording change. Claude Code 2.1.332 changed `/schedule`, permission prompts and the cloud offer in `/loop` to say "cloud scheduled task" instead of "routine" or "cloud schedule". Oleg's guide still uses the older terms, so its text differs from what those three places now show.

He replaces "routine" and "cloud schedule" with "cloud scheduled task" wherever the guide quotes those screens. He does not need to remove the older command from the guide, because `/routines` still works:

```
/routines
```